A freelancer building a quiz generator for a pub-trivia company wants her terminal to show a web address for each agent run she starts. She uses her client's API key, which lives in a workspace created for that project.

Every session in Claude Managed Agents (beta) has a trace link built from the session's ID. Right after creating the session with the Anthropic Rust SDK, one line prints it:

```rust
let session = client.beta().sessions().create(params).await?;
println!("Trace: https://platform.claude.com/workspaces/default/agents/sessions/{}", session.id);
```

The `default` segment is correct only for an API key in the Default workspace. Because this key belongs to a different workspace, she swaps `default` for that workspace's ID and keeps the rest of the address unchanged, with `session.id` at the end.